**Q: We changed our system prompt twice this month. For ongoing Claude chats, should I roll everyone back to the original prompt so the thinking stays valid?**

No, rolling back breaks it. The Claude API's prefix check for preserved thinking tests whether the conversation before a replayed `thinking` block is unchanged, and `system` and `tools` count. A running conversation's newest thinking was produced after the version of `system` and `tools` used in its last successful request. Returning to an earlier version makes that thinking invalid, and so does switching to your newest release. Keep sending each conversation the version from its own last successful request. The new system prompt and tool list belong in conversations that start from now on.